**Questions and answers: Admin API member lists in PHP, Ruby and Rust**

The Claude Admin API manages an organization's members, workspaces and keys, and SDK releases from August 26, 2026 on include it under the beta organization accessor. Its list endpoints deliver results in pages. Auto-paging means that the SDK requests the following pages while the caller iterates.

*What does the PHP call look like, and does the version matter?*
Members are listed with `$client->beta->organization->users->list(limit: 10)`. On the result, `->pagingEachItem()` auto-pages, and it is available in PHP SDK version 0.55.0 and later. `->getItems()` returns only one page.

*Ruby's `.data` looks like the member list. Is it complete?*
Not necessarily. After `client.beta.organization.users.list(limit: 10)`, `.data` holds a single page. Walking through every member takes `.auto_paging_each`.

*What does a Rust project need before it can call the Admin API?*
It needs the `admin` feature of the crate, added with:

```sh
cargo add anthropic --features admin
```

The member list is then requested with `client.beta().organization().users().list(UserListParams::new().limit(10))`.

*Does awaiting the Rust call return all members?*
No. Applying `.await` to that call yields one page, and `.auto_pager()` is the form that continues across pages.

*How do these one-page forms relate to the HTTP API?*
They match what a raw request delivers. Sending `GET /v1/organizations/users?limit=10` with curl or another HTTP client returns one page per request, and the caller uses cursor pagination to get the rest. PHP's `->getItems()`, Ruby's `.data` and Rust's `.await` likewise stop at one page, while the three auto-paging forms carry on to the later pages for the caller.